**How the Ralph Loop Stop Hook Depends on Bash**

Ralph Loop is a plugin for Claude Code that runs an iterative development loop inside the current session. The user starts it once with `/ralph-loop` and a task description. Claude works on the task and tries to exit, and a Stop hook intercepts the exit attempt and feeds the same prompt back. The loop repeats until completion or until the limit set with `--max-iterations` is reached.

That Stop hook is a bash script, `hooks/stop-hook.sh`. On Windows, the script requires Git for Windows to run properly.

The complication is that the `bash` command on a Windows machine does not always lead to Git Bash. It may resolve to WSL bash, which the plugin's README describes as often misconfigured. When that happens, the hook fails with errors like these two:

- `wsl: Unknown key 'automount.crossDistro'`
- `execvpe(/bin/bash) failed: No such file or directory`

The workaround in the README removes the ambiguity over which bash runs the script. The user edits the cached plugin's `hooks/hooks.json` so that the hook's command names the Git Bash executable by its full path:

```json
"command": "\"C:/Program Files/Git/bin/bash.exe\" ${CLAUDE_PLUGIN_ROOT}/hooks/stop-hook.sh"
```

The command has two parts. The first is the path to Git Bash, wrapped in escaped quotation marks, and the second is the location of the Stop hook script under `${CLAUDE_PLUGIN_ROOT}`.